**The "user" message that carries a tool result (Claude API, Python)**

A message with role `"user"` is the container for a tool result sent to Claude. Its `content` is a list holding the tool result block, which reports the output of the tool Claude requested. In Python, the message is appended to the conversation history kept in `messages`:

```python
messages.append({
    "role": "user",
    "content": [{
        "type": "tool_result",
        "tool_use_id": response.content[1].id,
        "content": result,
        "is_error": False
    }]
})
```

Here `result` is the tool's output and `response.content[1]` is Claude's tool use block.